"I installed it on Monday, so why can't Ren see it?" asks Beatriz, who leads a two-person design studio. She added a tool to Claude Desktop that works with their locally installed software and assumed her partner would have it too. On Ren's Mac, nothing new has appeared.

This is expected behavior. The tool is an MCP Bundle (`.mcpb`), a zip archive whose MCP server runs locally on the user's machine. Installation in Claude Desktop is per-user, so each user installs the bundle separately on their own system. Beatriz sends Ren the `.mcpb` file. Ren double-clicks it, drags it into the Claude Desktop window, or picks it under **Settings > Extensions > Advanced settings > Install Extension…**. In the installation UI, Ren reviews the details and permissions, configures required settings, grants permissions, and finishes the install.